Someone who wants to run Reddit advertising in Claude, from creating ads to managing them and reporting on them, can find a plugin for that work in the Claude marketplace. Each change it makes is held until the user approves it. The plugin is called Reddit Ads by Markifact.